# Worked Example: One Run of `/pr-review-toolkit:review-pr`

Suppose a developer has edited some error handling and updated a test file, without adding comments, docs or types. The developer runs the PR Review Toolkit plugin's command with no arguments:

```
/pr-review-toolkit:review-pr
```

**Step 1: scope.** The command directs Claude to check git status, list modified files with `git diff --name-only`, look for an existing pull request with `gh pr view`, and identify the file types. By default the agents examine the git diff.

**Step 2: agents.** code-reviewer is always applicable. The test changes bring in pr-test-analyzer, and the error handling changes bring in silent-failure-hunter. Neither comment-analyzer (for added comments or docs) nor type-design-analyzer (for added or modified types) applies here. code-simplifier is meant for after the review has passed, to polish and refine.

**Step 3: aggregation.** Once the agents complete, Claude is told to sort the findings into Critical Issues (must fix before merge), Important Issues (should fix), Suggestions (nice to have) and Positive Observations (what's good).

**Step 4: report.** The findings go into this template, where each line names the agent and the location:

```markdown
# PR Review Summary

## Critical Issues (X found)
- [agent-name]: Issue description [file:line]

## Important Issues (X found)
- [agent-name]: Issue description [file:line]

## Suggestions (X found)
- [agent-name]: Suggestion [file:line]

## Strengths
- What's well-done in this PR

## Recommended Action
1. Fix critical issues first
2. Address important issues
3. Consider suggestions
4. Re-run review after fixes
```